The Subbly plugin in the Claude marketplace, for the Subbly ecommerce platform, lists several tools whose names refer to subscriptions. Among them:

```
apply_subscription_discount
apply_subscription_item_discount
cancel_subscription
change_subscription_item_plan
change_subscription_item_variant
change_subscription_plans
```

Going by the names, two apply discounts (one to a subscription, one to a subscription item), one cancels a subscription, and three change an item's plan, an item's variant or a subscription's plans.